The house default palette of Anthropic's small-business plugin is a set of CSS custom properties used on its HTML pages when no business brand is known:

```css
--ink: #17211F;          /* primary text */
--paper: #F4F3EE;        /* page background */
--paper-raised: #FFFFFF; /* card surfaces */
--line: #DEDCD1;         /* hairline borders */
--accent: #0B6B5C;       /* ledger-teal */
--amber: #B9781F;        /* "review this" signal */
```

Three semantic tokens, `--good`, `--warn` and `--critical`, are kept separate from the accent and are never repurposed for branding.